A large tool result does not leave the context window just because the tool exchange is over. On Claude Haiku 4.5, and on Opus models before Claude Opus 4.5 and Sonnet models before Claude Sonnet 4.6, it stays in the input of the next `user` turn together with the tool definitions, prior messages, text responses and tool use blocks. New thinking in the current `assistant` turn takes up space too. What the Claude API removes by default on these models is limited to earlier thinking, which is why they are described as stripping previous thinking blocks.